No extra cost applies when a subscriber to one personal finance app in the Claude marketplace adds that app's connector to Claude, because the subscription already includes it. The connector allows questions about spending, budgets, or net worth to be answered from the subscriber's own data. The app whose subscription covers the connector in this way is Copilot Money.